**Authenticating the Claude Office add-in to an OpenTelemetry collector**

A customer-operated OpenTelemetry collector that expects authentication headers can get them from the Claude Office add-in along with its traces. The headers are written as comma-separated pairs, matching the convention of the standard `OTEL_EXPORTER_OTLP_HEADERS` variable:

```
key1=value1,key2=value2
```

In the add-in manifest, that string has to be URL-encoded. The manifest key that holds these collector headers is `otlp_headers`.